A property-management startup's engineer copies image digests straight out of a registry listing, runs the signature check for an MCP tunnel in Claude Enterprise, and sees it pass. She takes that as proof that she has the release she meant to install.

A pass doesn't show that. Older signed releases get through the signature check too, so the registry is the wrong place to look up what to verify. Read four values from the MCP tunnel releases page instead: the chart version, and one digest each for the chart, `tunnel-gateway` and `tunnel-client`. Every digest begins with `sha256:`.

Substitute them for `<chart-version>`, `<chart-digest>`, `<gateway-digest>` and `<client-digest>` in the cosign commands and in later steps, such as building images that add a forward proxy's certificate authority:

```
us-docker.pkg.dev/anthropic-public-registry/images/tunnel-client@<client-digest>
```